**Why would my EKS pod carry two service-account tokens?**

*A teammate's manifest for Claude API access adds a token volume, yet our ServiceAccount's role annotation already injects one. Looks redundant to me.*

The two tokens have different audiences and different jobs. When the ServiceAccount carries the `eks.amazonaws.com/role-arn` annotation, the EKS pod identity webhook automatically projects an IRSA (IAM roles for service accounts) token with `aud: sts.amazonaws.com` and publishes its path as `AWS_WEB_IDENTITY_TOKEN_FILE`. That one serves AWS role assumption and AWS API calls. The Anthropic exchange in Workload Identity Federation does not use it. For the Claude API, the pod needs a second token with `audience: https://api.anthropic.com`, mounted at a dedicated path, which is what your teammate's volume supplies.